**Question: I tried `.map()` on what `batches.results` gives me in the Claude TypeScript SDK. What's the intended way to consume it?**

Iterate it with `for await`, and await the call itself as well. Each item describes one request from the Message Batches API, and `result.result.type` gives the outcome. That field has four values: `"succeeded"`, `"errored"`, `"canceled"` and `"expired"`.

```typescript
for await (const result of await client.messages.batches.results(
  messageBatch.id,
)) {
  switch (result.result.type) {
    case "succeeded":
      console.log(result.custom_id, "has a reply");
      break;
    case "errored":
      console.log(result.custom_id, "failed");
      break;
    case "canceled":
      console.log(result.custom_id, "was canceled");
      break;
    case "expired":
      console.log(result.custom_id, "needs resubmitting");
      break;
  }
}
```

Note the doubled name: the outer `result` holds `custom_id`, and the inner `result.result` holds the type. Give each of the four types its own case.